# The served version and what stands in its way

A plugin in a Claude Enterprise organization keeps a history of versions, and one of them is the *served version*, the one members receive. The Plugins API changes it through `POST /v1/organizations/plugins/{plugin_id}`. Moving to a newer version is a promotion, and returning to an older one is a rollback.

Content scanning affects which versions are usable. While a version's `content_scan` reads `processing`, a request can be refused with `409` and the code `scan_pending`, which clears with a retry after the scan ends. If the scan blocks the version, the code is `scan_failed` with status `400`. Such a version cannot be served, and one remedy is to choose another version.

An earlier stage can also be left unfinished. An upload answered with `503` and `registration_pending` has had its files stored, although the plugin's skills could not yet be made available to members.

The encryption key matters too. When an organization uses a customer-managed encryption key and that key is unavailable, served-version changes return `400` with `cmek_key_disabled` or `cmek_key_network_blocked` until the key is restored.

The Compliance API Activity Feed shows part of this process. A successful promotion or rollback emits `claude_plugin_served_version_updated`, attributed to the API key as an `api_actor` with its `apikey_` ID. A write that changes no field or setting records nothing, so a repeated request that leaves things as they were adds no second entry.

Scans appear as `claude_plugin_security_scan_completed`, but only when they end with `status: completed`. The event is emitted for any `assessment`, so it is no proof of approval. An `errored` scan emits nothing, and a process that waits for the event alone could wait indefinitely.